**Q: Console settings for a Linked billing app apply the moment I hit Save, yes? I want to link a test customer straight away.**

Give it a little time. A saved change can take a few minutes to reach `auth.claude.com`, Anthropic's authorization server, so wait a few minutes after your final edit in the Claude Console before linking a customer. Scope changes show the effect: a pushed authorization request sent in the few minutes after you change the app's scopes, before the change arrives, is refused with `invalid_scope`. If that happens, wait and send the request again. This holds for OAuth apps using Linked billing, the beta Claude API feature that lets customers pay for usage through their own Claude organization.